Marisol manages marketing for a regional car dealership group. Her digital ad accounts feed Whatagraph, but a large part of her budget goes to radio spots and newspaper inserts, so the totals she shows the owner always come up short of what was really spent.

The Whatagraph Marketing plugin for Claude includes `add-missing-data` for this gap. It brings spend, revenue, leads or plans that live outside the connected ad platforms into Whatagraph, so that totals cover the whole budget. The kinds of spend its listing names include TV, radio, print, influencer, affiliate and retail media. Marisol's radio and newspaper costs fall under radio and print. Once they are brought in, they count in the totals alongside the money spent through her connected platforms.